Every time Elias finishes a firmware change, he pastes the same checklist into Claude Code: his team's rules for interrupt handlers, buffer sizes, and naming. He keeps the text in a notes file and sometimes forgets to paste it.

He can turn the checklist into his own code reviewer, written as a Claude Code subagent or skill. Either he or Claude invokes the reviewer during a session, and it runs wherever he runs Claude Code. Anyone who writes one can use it.

This differs from Code Review, the Team and Enterprise feature that is started by GitHub pull request activity or an `@claude review` comment and runs on Anthropic infrastructure. Elias wants his checklist applied while he is still working in a session, so a subagent or skill of his own suits him.